# Letter to a new teammate: speeding up someone else's Claude API app

You will often work on latency from a Claude Code session inside a repository that another team runs. Four habits matter there.

First, do not trust the shell. It may hold the credential variable and base URL that Claude Code itself uses, which need not be the application's. Before any timed run, compare both with the app's own config or code. If you are setting up work to continue while the owner is away, put both in the plan you state before they leave. When the code doesn't settle which credential and base URL the app uses, that unattended run is skipped.

Second, notice what has an owner. A prompt that somebody maintains or a model fixed by contract stays unchanged unless you are told otherwise. Mention it with the first change you propose. It is an assumption to state and move on from; ask only if the code makes it doubtful.

Third, ask about money once. Timed runs are billed API traffic, and a comparison of several ideas takes several runs. Get a single budget approved for the set, not one approval per run. An owner who has already named a budget needs only a one-line description of the run.

Fourth, leave gaps visible. Sometimes the documentation page for a lever (a change meant to cut the wait) fails to load and no stored reference has its facts. Say the fetch failed, give no figures, and rank the change as largest, medium or small against the other candidates. Seconds come only from timing, so an estimate should never be written to look like a measurement.